**Q: I picked a model in Claude Code and saw "for this session only · couldn't save it as your default". Did the switch fail?**

The switch worked, and only the save failed. Choosing a model with `/model <name>`, or pressing `Enter` on it in the `/model` picker, saves it as your default in your user settings file, `~/.claude/settings.json`. When Claude Code can't write that file, you get a notice like this:

```text
Set model to Fable 5.1 for this session only · couldn't save it as your default: ~/.claude/settings.json can't be written (EROFS)
```

Your current session runs on the model you picked. The default hasn't changed, though, so your next session starts on the old value. The text after the file path says what went wrong.